# Decision guide: structuring a deck with the competitive-analysis skill

The competitive-analysis skill, found in the market-researcher plugin of Anthropic's anthropics/financial-services repository, gives Claude rules for several structural choices in a competitive landscape deck.

**Has the user already decided?** If so, the decision stands. The skill treats these as fixed: exact titles and sections when specified, a chart when the user says chart and a table when they say table, every competitor or data point listed, and exact values when given. Titles must always fit without overflow, and elements must never overlap. Titles, visualization type, number of competitors and rounding are case-by-case when the user left them unspecified, as are the number of competitor categories and the dimensions to compare.

**How is the industry structured?** In Step 2, a vertically structured industry calls for value chain layers with the typical margin at each. A platform or network calls for ecosystem participants and the value flows between them. A fragmented industry calls for consolidation dynamics and margin differences by scale.

**How should competitors be grouped?** Step 4 offers four lenses:
- business model: platform, vertical, horizontal
- segment: enterprise, SMB, consumer
- posture: direct, adjacent, emerging
- origin: incumbent, disruptor, new entrant

When the user hasn't picked one, the skill suggests asking with `ask_user_question`, the tool for putting questions to the user.

**Which positioning visual fits?** Step 5 matches them as follows:

| Situation | Visualization |
|---|---|
| Two dominant competitive factors | 2×2 matrix |
| Multi-factor comparison | Radar/spider |
| Natural clustering into strategic groups | Tier diagram |
| Vertical industries | Value chain map |
| Platform markets | Ecosystem map |

Axis pairs for a 2×2, by industry, are in `references/frameworks.md`.